Whether an AI-initiated action was approved manually or automatically is one thing that Claude Cowork records as an event. Other events cover calls to tools and connectors, which files were read or modified, and which skills were used. Organizations on Team and Enterprise plans can receive this data after setting it up in the admin console. It is delivered through OpenTelemetry, an observability standard whose support Anthropic expanded on April 9, 2026.